**I just created an environment with `cma-server-admin` and now I have an environment key. Which component is supposed to get it?**

Give it to the workers that poll your server for that environment's work. In self-hosted Claude Managed Agents, a worker is the program (an `ant beta:worker` command or an SDK worker) that takes work from the server and runs the agent's shell and file tools in your sandboxes. The environment key authenticates two things: the work queue of the one environment it belongs to, and that environment's sessions. Its scope ends at that environment. Your applications use a separate credential, the server API key, for their requests to the server.